**Cost memo: what appending an instruction saves, and when it saves nothing**

A team runs a review assistant on the Claude Messages API with Claude Opus 5.6 and the Python SDK. Midway through a session, the reviewer learns that all suggestions must pass a strict typing policy. The cost of adding that rule depends on three things.

*Where the rule goes.* A mid-conversation system message is a `role: "system"` entry appended to `messages`, here after the latest `user` turn. The earlier turns remain byte-identical, so the prefix that the previous request cached can be read again instead of reprocessed.

```python
messages.append({
    "role": "system",
    "content": "From now on, every suggestion must include explicit type annotations.",
})

response = client.messages.create(
    model="claude-opus-5-6",
    max_tokens=1024,
    cache_control={"type": "ephemeral"},
    system="You are a code review assistant. Be concise.",
    messages=messages,
)
```

In this snippet, `client` is `anthropic.Anthropic()` and `messages` is the existing history, ending in a `user` turn.

*Whether caching is on.* Prompt caching is opt-in. The top-level `cache_control` field above turns on automatic caching, and an explicit breakpoint is the other way to enable it. A request with neither caches nothing and pays the regular input token price for the whole conversation. In that setup the system message still delivers its instruction, but no cached prefix exists for it to preserve.

*Whether the conversation is long enough.* Caching requires the minimum cacheable prompt length. A review of three short turns falls under it, so `cache_creation_input_tokens` and `cache_read_input_tokens` both report 0 even with `cache_control` set. The savings begin only after the conversation has grown past that minimum.